A kitchenware seller wants an ad that calls her blender the quietest on the market, though she has not said so as a fact and her product page does not claim it. The marketing-campaigns skill of the merchant agent in Anthropic's commerce-agents repository limits where product facts in campaign copy may come from. Claude is told to take them from the listing record, fetched with `get_listing`, or from the operator, the staff member working with the agent. A spec, a savings amount or a superlative that neither supplies stays out of the copy, so an unsupported "quietest" is left out.

Tone has its own rule. When no brand voice is saved and tone matters, the skill tells Claude to ask once and use the answer from then on. The seller describes her shop's voice one time.